**Where's the revoke control for an MCP tunnel connect token in Claude Enterprise?**

It's on the tunnel's page in claude.ai, and the revocation is done by an Owner, meaning someone with the Owner or Primary Owner role. The Owner opens the tunnel from **Organization settings > Tunnels** (https://claude.ai/admin-settings/tunnels), identifies the old token by its partial **Token** value, opens that token's three-dot menu and selects **Revoke**.

A connect token, the credential that the tunnel client reads at startup, is shown in full only once, at creation, so the match is made on the partial value. Before you ask the Owner to revoke it, confirm that every install of the tunnel stack has moved to the new token, since an install still using the old one disconnects.